**Keeping a coding agent responsive during long commands**

Suppose a Claude coding agent launches a test suite that takes 4 minutes, and the developer wants to answer the call at once and deliver the output afterward. That pattern is called async tools, and the Claude API offers it only for custom tools that the request defines, on models that support it. If the command currently goes through an Anthropic-schema client tool such as bash, the fix is to define a custom tool, for example `run_tests`, for the slow work. Its calls can then receive `status: "running"` as a first result.